Viktor, a platform engineer, would like the name of the watched service to be visible in an HTTP header when agents subscribe to incidents on his MCP server. At present it exists only among the JSON arguments, and he has been asking client authors to copy it over by hand.

The MCP Events extension has an annotation for this. SEP-3415 (created 2026-10-05, for protocol revision `2026-07-28` and later) gives each event type an `inputSchema`, the JSON Schema for its subscription arguments. As on tools, a property in that schema MAY carry an `x-mcp-header` annotation, which mirrors that argument into an HTTP header.

Viktor would put the annotation on the `service` property of his `incident.created` event type's `inputSchema`. It is optional and set per property, so `severity` can stay unannotated.